`server_tool_use` is the content block type that represents a web search call in a streamed Claude Messages API response. The block first appears in a `content_block_start` event, where it carries the name `web_search`, an ID such as `srvtoolu_014hJH82Qum7Td6UV8gDXThB`, and an `input` that is still an empty object. This event comes from a `claude-opus-5-6` stream:

```sse
event: content_block_start
data: {"type":"content_block_start","index":1,"content_block":{"type":"server_tool_use","id":"srvtoolu_014hJH82Qum7Td6UV8gDXThB","name":"web_search","input":{}}}
```